`terraform apply -replace=...` must never target a grant from `customer-bucket-setup-gcs.tf`, the Terraform file that sets up Google Cloud customer-owned storage for Enterprise Frontier Safeguards (beta). The same ban applies to `terraform taint` on a grant. A third prohibited action is deleting `prevent_destroy` from the file. Modifying what the file created can lose data or end Anthropic's access to your bucket.